`tres-report-analyzer`, the skill in the TRES Finance plugin for Claude Code that summarizes TRES Finance XLSX reports, specifies how Claude should close a findings summary. The response ends with a brief note about what the user can ask as a follow-up. The skill supplies this sample wording: "I can drill into any specific asset or wallet if you want a closer look". That sentence is an example of the closing note rather than required text.